**The Owkin connector in Claude Code**

The Owkin connector, which exposes Owkin's Pathology Explorer agent, is used in Claude Code after it has been connected in Claude. The user signs in to Claude Code with the same Claude account, running `/login` to switch accounts, and then restarts Claude Code. Running `/mcp` should list the connector in the claude.ai section. If it isn't shown, the user selects Show unused connectors at the end of that section.